Short, tightly scoped jobs, along with workloads where latency matters and intelligence is not the sensitive factor, are the cases for which `low` effort should be kept on Claude Opus 4.8. Where the pressure is cost, and reducing tokens justifies trading off intelligence, `medium` is a good fit. Both are values of the effort parameter, which exchanges capability for faster speed and lower costs.